**Chasing an overdue ACME invoice with a vendor-specific template**

To remind ACME Corp about a late invoice, the email-agent demo in `claude-agent-sdk-demos` needs four values, and none can be omitted: the strings `invoiceNumber`, `amount` and `dueDate`, plus the number `daysPastDue`. The recipient is absent from the `parameterSchema` (the template's JSON schema for parameters) because the TypeScript handler fixes it in code:

```typescript
const { invoiceNumber, amount, dueDate, daysPastDue } = params;
const acmeEmail = "accounts.payable@acmecorp.com";
```

The example action template that does this is the file `send-payment-reminder-to-acme.ts`, identified as `send_payment_reminder_acme`.